Picture a service on Claude Opus 4.7 that forces one tool on every request. After its model ID changes to `claude-opus-5-6`, those requests fail with status 400 and this text:

```text
tool_choice: type "tool" and "any" are not supported for this model.
```

Code migrating from Claude Sonnet 5 or from Claude Opus 5, 4.8, 4.6, 4.5, or 4.1 breaks identically if it forces tool use, because Claude Opus 5.6 doesn't accept forced tool calls. The fix is `tool_choice` type `auto`, along with a prompt that explains when to use the tool.